**New to this. What does each row of the Claude Messages usage report actually count?**

Each usage item from the Claude API's legacy `GET /v1/organizations/usage_report/messages` endpoint holds token counts and a count of web searches. `uncached_input_tokens` is the number of uncached input tokens processed, `cache_read_input_tokens` counts input tokens read from the cache, and `cache_creation` covers input tokens for cache creation. `output_tokens` counts generated tokens. `server_tool_use` holds server-side tool metrics, and its `web_search_requests` field is the number of web search requests made. Part of an item:

```json
{
  "uncached_input_tokens": 1500,
  "cache_read_input_tokens": 200,
  "output_tokens": 500,
  "server_tool_use": {
    "web_search_requests": 10
  }
}
```

The endpoint is legacy, so use `GET /v1/organizations/analytics/usage` for new integrations.